**Found a folder of eval cases in our Claude app's repo. What can I verify alone, and what needs a human?**

Start by reading the cases. Then audit three things: the cases, the runner that sends them through the app, and the grader that scores the outputs. Report the findings before deciding how much to reuse.

Whether the inputs are still representative of real traffic is a question to put directly to the app's owner, so don't infer it from the files. In the same conversation, ask where the expected outputs came from: written by a human, verified by a human, or produced by a model, and if so which one.